**Same picker entry, different limits**

Two data analysts connect Claude Desktop to the same LLM gateway and choose the same ordinary entry in the model picker. One laptop's sessions work with far more conversation than the other's, and their administrator, Tomasz, wants to know why.

A session behind a gateway assumes its context window instead of reading it from the provider. On a standard picker entry, the assumption is:

- **1M tokens** for a model that the session recognizes as having a native 1M context window.
- **200K tokens** for any other model ID without `behavesAs`, including an ID that the session doesn't recognize.

The app version also counts. On Claude Desktop versions earlier than 2.19675.0, a session assumes 200K tokens on the standard entry for every model. Tomasz should compare the version on each laptop along with the model ID.